**Two steering techniques from my old integration: which survive?**

*Our extraction code seeds the assistant turn with an opening phrase, and another path pins one specific tool. Can either stay on Claude Fable 5.2?*

Neither can. Seeding the assistant turn is called prefill, and it returns a 400 error on Claude Fable 5.2 and Claude Mythos 5.2. Move that guidance into the system prompt as an instruction, for example by describing how the reply should begin.

Pinning a tool with `{type: "tool", name: "..."}` returns a 400 error too, as does requiring some tool call with `{type: "any"}`. The Messages API accepts two tool choice values for these models: `{type: "auto"}`, which is the default, and `{type: "none"}`. Both restrictions are unchanged from Claude Fable 5.1.